**Quick reference: early exits from a Python async tool loop on the Claude Messages API**

An async tool loop runs slow tools in the background and reports their final results late. In Anthropic's tutorial program, three events can end it sooner than planned, and each calls for a different response.

**A response is cut short.** The program prints `Claude stopped early: max_tokens` and leaves that response out of `messages`. Increase `max_tokens` in the `client.messages.create` call and run it again.

**A request fails for good.** The client is created with `max_retries=10`. Those attempts normally last less than a minute, though they take longer when the API specifies a wait. The loop ends if the final retry fails or if the error is one that the SDK doesn't retry, and the running work is stopped. Accept this for work that is cheap to repeat. For work that has to survive, catch overload and connection errors and send the request again while calls are running, using a delay and a limit.

**A tool raises an error.** This exit should be removed. When a quick tool fails or a slow one can't start, reply to that call with a `failed` result. Letting the error escape drops Claude's response and any late results ready to go, leaves their calls `running`, and can produce the `unexpected tool_use_id` error when the conversation is resent.

Every exit passes through the same gate:

```python
try:
    run_loop()
finally:
    end_running_calls()
```

`end_running_calls()` picks up finished but unsent results through `take_finished(0)`, appends a failed result per call still running, and clears its tracking state. It then calls `stop.set()` and `executor.shutdown(wait=False, cancel_futures=True)`, and hands whatever it gathered to the history helper `add_results`.